**I maintain an MCP repository and just learned that our release process was compromised. Do I fix it first and tell people once it's contained?**

Do both at once. A compromise of the release process counts as a severe incident in the Model Context Protocol (MCP) project. Maintainers who learn of a severe incident or an actively exploited vulnerability must notify a Core Maintainer or Lead Maintainer immediately, in `#security-disclosures` on Discord. The notification happens while you fix the problem and never instead of fixing it, so keep working on the fix after you post. This duty is part of the project's EU Cyber Resilience Act (CRA) stewardship process, in which the person you notified takes the matter to the Linux Foundation CRA steward.